**The sign-in callback port is different every time, and Okta wants an exact match. Can I pin it?**

Yes, with the integer `redirectPort` in the `inferenceGatewayOidc` object of Claude Desktop on 3P (third-party deployments). It fixes the loopback port used for the sign-in redirect. Left unset, the app picks a free port on each sign-in. That is the right setting for Microsoft Entra ID, which accepts any loopback port.

Okta and other identity providers that require an exact port match need it set. Choose a port, then register `http://127.0.0.1:<port>/callback` with the provider using that same number. If `redirectHost` is `localhost`, register `http://localhost:<port>/callback` instead. `inferenceGatewayOidc` is deprecated in favor of `inferenceIdpOidc`, but it keeps working and has no end date.